The author of a command-line commit-message helper in Java gets a response back from Claude and wants only the words on the terminal. She expected a single string, but what she holds is a `Message` object.

In the Anthropic Java SDK, the reply is carried in content blocks, reached through `message.content()`. Printing the text means going over those blocks and handling each one's text block if it is present:

```java
Message message = client.messages().create(params);

message.content().forEach(contentBlock ->
    contentBlock.text().ifPresent(textBlock -> IO.println(textBlock.text())));
```

Here `client` is an `AnthropicClient` and `params` is a `MessageCreateParams`. Two different `text()` calls appear. The one on `contentBlock` is followed by `ifPresent`, so the lambda runs only when a text block exists. The one on `textBlock` yields the text to print. The snippet uses JDK 25 style, and on an earlier JDK `System.out.println(...)` replaces `IO.println(...)`.